**A teammate insists that creating `.claude/agents/` while a session is running always means restarting. Still true?**

That advice fits older releases. Before Claude Code v2.1.329, if the `agents` directory was created partway through a session, the session had to be restarted before the filesystem-based subagents (agents defined as markdown files) in it would load. If you're on one of those versions, restart after making the directory.

The condition is tied to versions earlier than v2.1.329. In general, Claude Code watches `~/.claude/agents/` and `.claude/agents/` and picks up new or edited agent files within seconds. Separate restart cases remain: sessions launched with `--disable-slash-commands`, and agent files under added directories.